**Q: Our eval has no task for a couple of agent combinations that run together in production. What will the single agent loop kit tell us to do after the baseline?**

It will recommend closing that gap before any change. The single agent loop kit (anthropics/single-agent-loop-kit) calls such a combination a chain. When chains are uncovered, the check-in at the end of Step 1: Baseline makes its recommendation to add tasks for them and run those tasks on the unchanged system first, and it gives the token estimate for that run. Running them early gives each new task a baseline row before anything changes. This matters because the usual failure is a dropped handoff, where the second agent never gets what the first found, and the eval catches that only on a chain it has a task for.